Claude Tag's Amplitude connector, which lets Claude answer product-analytics questions in channels where it is on, reaches new and existing threads differently. New threads pick up the connector on their own. In an existing thread, a member asks Claude to use Amplitude by name. The suggested check of a newly added connector also takes place in a new thread.